**Q: One of our skills was created, edited and switched on last week, but filtering the Compliance API feed on `claude_skill_created` returns nothing for it. Is the feed dropping events?**

Check whether that skill works as a plugin. In the Compliance API activity feed (`GET /v1/compliance/activities`), such a skill is recorded under plugin activity types instead of skill types. These replace the matching `claude_skill_*` types: `claude_plugin_created`, `claude_plugin_deleted`, `claude_plugin_enabled`, `claude_plugin_disabled`, `claude_plugin_version_created`, `claude_plugin_served_version_updated`, `claude_plugin_security_scan_completed` and `claude_plugin_security_scan_override_updated`.

One mapping is less obvious. When a skill that works as a plugin is replaced, the feed records `claude_plugin_version_created` in place of `claude_skill_replaced`. To find your skill's creation, filter on the plugin type:

```
GET /v1/compliance/activities?activity_types[]=claude_plugin_created
```